**The Remember Plugin: Tiered Memory for Claude Code**

Remember is a plugin listed on the Claude marketplace that gives Claude Code continuous memory. Its method has three verbs: it extracts conversations, summarizes them, and compresses them into tiered daily logs. A tiered log is a record kept at several levels, with material moving from one level to the next as it is consolidated.

According to the plugin's listing, Remember captures Claude Code sessions automatically, compresses them through Claude Haiku, and reloads context when a new session starts. The listing describes the result as Claude remembering what the user worked on yesterday, including the files that were changed, the decisions that were made and the point where work left off. The user makes no manual effort to keep this record.

The memory pipeline works in layers. At the first layer, a session is extracted and filtered. Claude Haiku then summarizes what remains into daily buffers, which hold the summarized entries for a given day.

Two scheduled steps act on those entries afterward. Hourly compression consolidates entries from the same day. Daily consolidation organizes everything into two kinds of files: "recent" files, which cover 7 days, and "archive" files, which hold older material. The daily buffers, the recent files and the archive files together make up the layered record that Remember keeps of a user's work in Claude Code.